A hospital-staffing app's ticketing integration sets a due date for each report of potential misuse by adding a week to the moment the ticket was opened. Tickets sometimes open a day or two after the report arrives, so the due dates drift late.

These reports are Safety Cases from Enterprise Frontier Safeguards (beta), and the clock starts at the Safety Case's `created_at`, the time when Anthropic sent it. The response is due within 7 calendar days of that timestamp. Weekends count, and the time at which someone first noticed the case doesn't matter. The integration should compute the deadline from `created_at`.

The ticket also needs real work behind it before anyone responds. A response confirms that the organization investigated and identified the cause and, if there was a violation, took steps to ensure that it does not happen again.